**Letting an owner or accountant check a report's math**

An owner, or the accountant who works for them, may want to verify how a report's figures were reached. That check needs all the data that was pulled, with nothing changed. In the report-builder skill from Anthropic's small-business plugin, the output template sets aside a place for it: the Raw data tab, which sits at the end of the XLSX workbook produced on each run.